An admin who wants to shut off group direct messages with Claude in Slack while keeping one-to-one direct messages won't find a dedicated control, because Claude Tag has none for group conversations only. What does affect them is shared with other uses. Switching Claude Tag off for a workspace ends group direct messages there. Otherwise they follow the two settings that one-to-one messages follow, `Who can tag Claude` and `Allow direct messages`.